Five developers at a car-rental company share a damage-report classifier that runs around the clock. Whenever someone changes jobs, a teammate swaps in their own Claude credential, and the relay has already failed once.

The relay exists because a personal Developer API key stops working when its owner leaves the organization or is removed. For a shared or unattended workload that has to use a key, Claude Platform offers the service account key. It acts as a service account, not as a person, so one departure doesn't break it. It stops when the service account is archived or when the key expires. If it's scoped to one workspace, it also stops when that workspace is archived or the account loses access.

Only organization admins can create one. The team asks an admin, who chooses a service account under **Linked account** when creating the key in the Claude Console.